**I'm scripting `docker compose up -d` for our self-hosted Claude Managed Agents server. The stack was first started with several `-f` files. Anything the script has to respect?**

Two conditions apply each time `docker compose up` runs for this server.

First, repeat the file selection. Pass the same `-f` options that started the stack, or the same `COMPOSE_FILE` value if the stack was started that way.

Second, run the command in a clean environment. None of these may be set in the terminal:

- `ANTHROPIC_` variables
- `CMA_` variables
- `SSL_CERT_` variables
- proxy variables

Have the script check for them before it calls `up`. If you're running it to fix a risk detection problem, search `docker compose logs migrate cma-server` before the server restarts.